**Q: Am I right that `agentpolicy collect-audit` reads the gateway's logs and not an audit file in the sandbox?**

Yes. In the openshell-policy reference in anthropics/claude-quickstarts, `agentpolicy collect-audit` takes its evidence from the OpenShell gateway's log stream. This is a workaround. The project found that NVIDIA OpenShell 0.1.2 never wrote its OCSF JSON file, the structured audit log documented as `/var/log/openshell-ocsf.YYYY-MM-DD.log`, under the docker compute driver, even with `ocsf_json_enabled` set to true. With no structured trail to read, the evidence is parsed from text. The project's ISSUES.md reports the missing file to OpenShell's maintainers and says a workaround can go once its issue is fixed upstream.